**Q: My Zoho Books connection is working fine, so why does the month-end close in the Small Business plugin still want me to export a report by hand?**

The Zoho Books connector has no P&L (profit and loss) endpoint. For that reason, the month-end-prep skill in Anthropic's Small Business plugin tells Claude to request the Profit and Loss export before Step 2 of the close runs, even when the connector is connected. In Zoho Books the path is Reports → Profit and Loss → Export, set to the target month. Claude is also told to give the reason in one line, worded as: "Zoho Books doesn't expose reports through the connector, so I need the P&L export; everything else I can read directly."